A newly hired sales rep at a logistics software firm wonders how Claude could judge whether a lead is a good fit when she has never explained what her employer sells. The prospect skill in the Common Room plugin calls this "company context": what the user's company sells and who it sells to, its ICP.

The skill gives Claude an order for finding it. `Me.company` supplies the company's name, domains and a summary. If that is empty, Claude looks the company up as an Organization, then searches the web. If neither helps, it asks the user, once per session. The skill also tells Claude to load company context only when a step uses it, meaning fit, ICP or positioning. A plain lookup does not call for it.